Nadia set up her team's legal tooling when all of her company's users lived in California. Today a request for personal data arrives from someone in Dublin, and she asks whether the usual analysis still holds.

It may not. The dsar-response skill in Anthropic's privacy-legal plugin, from the claude-for-legal repository, assumes the jurisdictional scope specified in the user's configuration. Privacy rules, response deadlines and lawful bases vary materially by jurisdiction, and the skill contrasts GDPR, state consumer privacy laws and sectoral regimes. It warns that if the data subject, the processing activity or the controller is in a different jurisdiction than configured, its analysis may not apply as written. Nadia's requester lives outside her configured scope, so she should check the deadline and the rules before relying on the draft.